"Do we pay for every model we list, even the ones that never ran?" The owner of a mushroom-foraging guide app asks this after his developer sets up backup models behind `claude-sonnet-5-6`.

The setup uses server-side fallback, which has the Claude API retry a refused request on another model. It is a beta feature with the header `server-side-fallback-2026-07-01`. Two kinds of attempt are never billed. The first is an attempt skipped by sticky routing, the behavior that bypasses the first model on later turns when `fallbacks` is still sent. The second is an attempt that couldn't start.

At the other end, the attempt that answered the request is always billed, at the prices of the model that ran it. Declined attempts fall in between: a decline partway through output is billed, and a decline before any output is billed only in the billed categories.